# How to Send a Tool Request with Adaptive Thinking (Claude Sonnet 5.5, Python SDK)

These steps build a first Messages API request that gives Claude Sonnet 5.5 a tool and lets it reason before answering, using the Anthropic Python SDK.

**1. Describe the tool.** Every entry in the `tools` list has three parts: a `name`, a `description` and an `input_schema` that spells out the arguments. This weather tool takes an object with one required string.

```python
import anthropic

client = anthropic.Anthropic()

tools = [
    {
        "name": "weather",
        "description": "Get current weather information for a location.",
        "input_schema": {
            "type": "object",
            "properties": {
                "location": {
                    "type": "string",
                    "description": "The location to get weather for.",
                }
            },
            "required": ["location"],
        },
    }
]
```

**2. Leave room in the output limit.** Tokens that Claude spends on thinking are counted against `max_tokens`, so the value needs headroom beyond the visible answer. The Claude Cookbook notebook on extended thinking with tool use picks 16000.

**3. Ask for readable reasoning.** The `thinking` parameter has a `display` field. On Claude Sonnet 5.5 its default is `"omitted"`, under which thinking blocks (the response blocks that hold the reasoning) come back with empty text. Choose `"summarized"` to receive a summary of the reasoning that you can print.

**4. Send the request.** The `effort` value in `output_config` controls how hard the model thinks.

```python
user_message = {
    "role": "user",
    "content": "Should I move tonight's outdoor dinner in Paris indoors? Use the tool, then recommend.",
}

response = client.messages.create(
    model="claude-sonnet-5-5",
    max_tokens=16000,
    thinking={"type": "adaptive", "display": "summarized"},
    output_config={"effort": "xhigh"},
    tools=tools,
    messages=[user_message],
)
```

The call carries thinking, effort and tools side by side as ordinary arguments of `client.messages.create`.